A homework-help app shows students a notice whenever the agent's action is blocked. The first version printed `high_risk` on screen, taken directly from the event, and the developer is unsure which of two similar fields to read.

The event comes from Claude Managed Agents (beta) under the `auto` permission policy, where the server evaluates each tool call. A denied call's tool use event contains:

```json
{
  "evaluated_permission": "deny",
  "evaluation": {
    "type": "auto",
    "evaluated_permission": {
      "type": "deny",
      "reason_code": "high_risk"
    }
  }
}
```

When `evaluation.type` is `"auto"`, the nested `evaluated_permission.type` repeats the top-level outcome, so either field works. The `reason_code` accompanies `ask` and `deny` outcomes. It exists for the client to branch on and to keep in audit records, and it isn't text for end users. The app should map it to its own wording and tolerate codes it doesn't recognize.